**Lab exercise: write two thread requests without the helper (Python SDK)**

*Goal.* Build a message thread on the Claude API by setting the `thread` field yourself. Message threads (beta) hold a conversation on the server briefly, so each later request sends only what is new. The SDK's thread helper is optional: cURL, the CLI and an ordinary SDK request can all carry the field.

*Step 1.* Open the thread with the full conversation and the system prompt.

```python
client = anthropic.Anthropic()

first = client.beta.messages.create(
    model="claude-opus-5-6",
    max_tokens=1024,
    cache_control={"type": "ephemeral"},
    system="You are a support agent for Acme. Keep replies short.",
    messages=[{"role": "user", "content": "Hi! I have a question about an order."}],
    thread={"type": "create"},
    betas=["message-threads-2026-08-12"],
)
```

*Step 2.* Continue from the `id` of that response, with no `system` and no `tools`.

```python
second = client.beta.messages.create(
    model="claude-opus-5-6",
    max_tokens=1024,
    cache_control={"type": "ephemeral"},
    messages=[
        {"role": "user", "content": "How long does standard shipping usually take?"}
    ],
    thread={"type": "continue", "previous_message_id": first.id},
    betas=["message-threads-2026-08-12"],
)
```

*Check your understanding.*

1. Why does `betas` appear twice? The `message-threads-2026-08-12` header belongs on every request of a thread, the continue requests included, and the set of betas has to stay the same throughout.
2. What if step 2 also included the greeting from step 1? The API does not compare incoming messages with the ones it holds. The greeting could end up in the conversation twice, or the request could return an error.
3. What if step 2 began with Claude's first reply? A continue request that starts with the previous response returns an error.
4. What does a continue request usually begin with? A `user` message. It holds either the next user turn or, when the previous response contained a `tool_use`, the `tool_result` blocks that answer it.